The `evaluated_permission` check in Claude Managed Agents (beta) has a defined scope and a defined moment: it applies to each custom tool call individually, and it happens before your application executes that call. SDK naming varies by language, with Java and PHP using `evaluatedPermission` while C# and Go use `EvaluatedPermission`. The value read is `allow` (run the tool and send the result), `ask` (approve or deny first, and run only if approved) or `deny` (skip the call).